Prompt caching saves less when agent sessions are short, because cached tokens get few re-reads. Anthropic's internal Claude Managed Agents task set had a median of 4 requests per session. Most input tokens arrived as tool results on the second or third request, so they were read from the cache only once or twice. On Claude Haiku 5.5 the caching factor, meaning the token cost without caching divided by the token cost with it, was just 1.7 with each session priced by itself.